**I toggled `/fast` while Claude was in the middle of something in Claude Code and I'm not sure anything changed. When should I expect it to?**

`/fast` changes fast mode, and Claude Code runs the command immediately rather than queueing it. The speed itself changes by your next turn. When you are turning fast mode off, the change can arrive earlier than that.

There's a separate effect on the model. If switching fast mode on also switches your model, Claude Code starts using that new model from the next request it makes in the turn that's still running, without waiting for the turn to finish.